**Models supported by the MCP connector**

The MCP connector of Claude Managed Agents (beta), which connects agents to Model Context Protocol servers, supports twenty model IDs. Grouped by family, they are:

- Fable: `claude-fable-5-2`, `claude-fable-5-1`, `claude-fable-5`
- Mythos: `claude-mythos-5-2`, `claude-mythos-5-1`, `claude-mythos-5`, `claude-mythos-preview`
- Opus: `claude-opus-5-6`, `claude-opus-5-5`, `claude-opus-5`, `claude-opus-4-8`, `claude-opus-4-7`, `claude-opus-4-6`, `claude-opus-4-5-20251101`
- Sonnet: `claude-sonnet-5-6`, `claude-sonnet-5-5`, `claude-sonnet-5`, `claude-sonnet-4-6`
- Haiku: `claude-haiku-5-5`, `claude-haiku-4-5-20251001`

Two of these IDs carry a date suffix: `claude-opus-4-5-20251101` and `claude-haiku-4-5-20251001`.